When the interface of a Zoom Video SDK app on iOS falls out of step with the session it represents, the result is called UI desync. The suggested way to avoid it is to manage the session with a deterministic state machine. That recommendation appears among the important notes of the iOS Video SDK skill in the Zoom plugin, a partner-built Claude plugin hosted in Anthropic's knowledge-work-plugins repository.